`externalKeys.*` and `usageAnalytics.list` are examples of IAM permissions that Claude Models on Google Cloud (Anthropic managed) checks on the Anthropic organization instead of on a workspace. Of the three predefined roles, `roles/claude.admin` alone includes them. Workspace permissions are a different matter: `environments.processWork`, `messages.create` and `messages.countTokens` are already part of `roles/claude.user`, so none of those three is a reason to grant the admin role.